**Claude Code: `[ACTION REQUIRED]` Consumer Terms and Privacy Policy messages**

`[ACTION REQUIRED] We've updated our Consumer Terms and Privacy Policy` and `[ACTION REQUIRED] An update to our Consumer Terms and Privacy Policy has taken effect` are Claude Code notices that need a step from the user. The message itself names that step: run `claude`, or open the link. When the notice also names an account, the user has to sign in to claude.ai as that particular account.